Six measures go beyond counting lines of code when teams assess an agentic coding rollout: how much sprints deliver, how long tasks take, how fast legacy migrations move, how satisfied developers are, how long onboarding lasts, and how much other functions depend on engineering. Anthropic's guide to scaling agentic coding names them sprint throughput, task completion time, migration velocity, developer satisfaction, onboarding duration and cross-functional efficiency.